# Code review: an archiving server for Inference hooks

**Change under review:** an AI security server for a Claude Enterprise organization. Inference hooks post governed transcripts to it before inference. It saves each one, counts usage, and returns this verdict every time:

```json
{"action": "allow"}
```

**Comment 1, approved.** Saving transcripts on arrival and always answering `allow` is the real-time archival pattern. It receives data by push, in place of polling the Compliance API, which retrieves records after the fact. The usage counts are prompt telemetry, taken at the moment of use. Rules such as a model allowlist, project-scoped restrictions or working-hours controls could be enforced here later.

**Comment 2, change requested.** The tool count reads only `tool_call` events, which the **Validate tool calls** setting enables. Those events might leave out some of claude.ai's own tools, for instance ones that supply the user's local time, read past chats and saved memory, search for other tools, suggest connectors or switch to a larger model. Read the following `prompt` event too, since it includes those calls and their results. If the conversation produces no further `prompt` event, that second chance never comes.

**Comment 3, change requested.** The description claims that attachments are archived. Prompt frames hold an attachment's extracted text and metadata, never raw file or image bytes. A screenshot's image content won't be there, and a document might be represented only by the parts Claude reads as text.

**Comment 4, scope.** This server blocks nothing, so don't describe it as data loss prevention (DLP). That deployment, the most common one, forwards transcripts to a DLP scanner and denies prompts with regulated or classified material. File checks (beta) can likewise deny a covered upload by its Microsoft Purview sensitivity labels (MIP labels) while **Send file content** stays off.